**How do I confirm on Helm that the CA setup just generated actually signed the tunnel's server certificate?**

For a Claude Enterprise MCP tunnel whose certificate authority (CA) was created by the setup component, run this once setup has passed. Substitute your install's name if it isn't `mcp-tunnel`.

```bash
kubectl -n mcp-tunnel get secret mcp-tunnel -o jsonpath='{.data.ca\.crt}' | base64 -d > ca.crt
kubectl -n mcp-tunnel get secret mcp-tunnel -o jsonpath='{.data.tls\.crt}' | base64 -d |
  openssl verify -no-CApath -no-CAstore -CAfile ca.crt &&
  kubectl -n mcp-tunnel rollout restart deployment/mcp-tunnel &&
  kubectl -n mcp-tunnel rollout status deployment/mcp-tunnel
```

Watch the first line: it overwrites any `ca.crt` already in your current directory. The rest decodes the Secret's `tls.crt` and verifies it against that CA. Because the commands are chained with `&&`, the restart and the status check run only when verification succeeds. Continue only on `OK`, and revoke nothing otherwise.